One upstream event can reach an MCP client twice, for example once through a webhook emit and again through a poll backfill. The client can discard the duplicate when both copies carry the same identifier, which is why a server author SHOULD pass through the stable identifier that the upstream system already uses. If the author provides none, and only then, the server SDK makes one up. In the Model Context Protocol Events extension (SEP-3415, created 2026-10-05), this server-assigned field is `eventId`.